**I'm writing tests for a hand-written Claude tool loop in Go. How many normal ways out of the loop do I need to cover?**

Two. The common exit happens when the response's stop reason is neither `anthropic.StopReasonPauseTurn` (a server-side tool paused, so the loop re-sends) nor `anthropic.StopReasonToolUse` (Claude is asking for a tool). The second exit is rare: the stop reason is `tool_use`, yet the response contains no tool call. Your results slice then stays empty, and the loop breaks so that it never sends an empty user message.

```go
if resp.StopReason != anthropic.StopReasonToolUse {
    break // exit 1, checked after pause_turn is handled
}
// ...fill toolResults from the tool calls...
if len(toolResults) == 0 {
    break // exit 2
}
```

Request errors and too many consecutive pauses are separate failure paths, which the Claude Go SDK's sample loop ends with `log.Fatal`.